No name, email or other identifying detail is needed to register an end customer (a person or company using Claude through your product) with the Claude API. You decide how much to share, down to nothing at all: a body of `{}` sent to `POST /v1/user_profiles` is accepted, because no field is required. Since such a body omits `access_type`, the resulting user profile has the type meant for your product's customers, `application`.